**We already start Claude Code through our own launcher in the terminal. Can the desktop app use the same one?**

It can, in many sessions. Claude Desktop on 3P (third-party deployments) has the boolean key `claudeCodeProcessWrapperEnabled` ("Use Claude Code's corporate launcher", since 2.7032.0). When it is on, the app starts Claude Code through the launcher named by `processWrapper` in Claude Code's managed settings.

The launcher is taken from the device's managed settings, not from server-managed settings. For SSH sessions to Linux or macOS, the host's managed-settings files are used. The launcher is not used for sessions on a Windows device or in WSL, nor for tasks, connection tests or title generation. Have it supply a credential such as `ANTHROPIC_AUTH_TOKEN`, or replies can fail.